`anthropic.Anthropic(max_retries=10)` creates the client in Anthropic's Python async tool loop tutorial for the Claude Messages API; the SDK's default is 2 retries.

```python
client = anthropic.Anthropic(max_retries=10)
```

Those 10 retries are usually over in under a minute, and take longer when the API says how long to wait. Should the last one fail, or the error be one that the SDK doesn't retry, the loop ends and its cleanup stops the background work. Work that has to survive needs more: catch overload and connection errors, then resend the request while calls are running, using a delay and a limit.